Rule R4 of the science reference in Anthropic's `k12-lesson-differentiation` skill names six failure modes for below-level scaffolds. The first is pre-telling the explanation before students investigate. The second is removing the investigation by handing these students a reading or video while others investigate. The third is simplifying the phenomenon, since all tiers observe the same one. The fourth is keyword strategies such as "Look for the word 'heat' — that means energy transfer." The fifth is answer-revealing support stations, and the sixth is literacy-only scaffolding used as a substitute for science practice scaffolding.